`top_p`, along with `temperature` and `top_k`, is one of the three sampling parameters that Messages API requests to Claude Haiku 5.5 should omit. Removing all three is a step in migrating from Claude Haiku 4.5 or an earlier Haiku model. The work of guiding the model's behavior passes to prompting, so a team that relied on these parameters states what it wants from Claude Haiku 5.5 in the prompt.